**Q: Zoom BYOS recordings: where in the bucket do they land?**

Zoom Video SDK BYOS (Bring Your Own Storage), which writes cloud recordings directly to your Amazon S3 bucket, stores them at this path:

```
Buckets/{bucketName}/cmr/byos/{YYYY}/{MM}/{DD}/{GUID}/cmr_byos/
```

Reading from the left, `{bucketName}` is your bucket's name, followed by the fixed segments `cmr/byos`. Next come three date segments for year, month and day, then a `{GUID}` segment, and finally a folder named `cmr_byos`. The BYOS guide in the Zoom plugin for Claude gives this structure as the location of BYOS recordings.